`claudeAiImport.enabled` (boolean, default false) in Claude Desktop on 3P (third-party deployments) lets users go to Settings → Import & export and import a Claude.ai data export, earlier sessions on the device, or another device's Claude Desktop export, which they confirm is their own. Memory and some app preferences apply at once. Artifacts other than live artifacts come where users can list and open them, unless the type's setting is off. Tasks, plugins, and skills arrive turned off, and local MCP servers start when the user adds them in a dialog. Each needs its setting on: `scheduledTasksEnabled`, `userPluginUploadsEnabled`, `skillCreationEnabled`, `isLocalDevMcpEnabled`.

```json
{ "claudeAiImport": { "enabled": true } }
```